**`authentication_error` (401): order of recovery**

`authentication_error` on a request that used a customer's access token calls for the lightest fixes first. In Claude Platform linked billing (beta), resend the Claude API request with the customer's newest access token, or refresh the OAuth tokens. Link the customer again only if one of these is true:

- their profile shows as **Unlinked**
- you hold no refresh token for them
- the refresh returns `invalid_grant`